A cloud platform is one of two ways to reach Claude, the other being the first-party Claude API. Cloud access runs through AWS, Google Cloud or Microsoft Azure. Requests made on a cloud platform authenticate with the credentials of that platform. Four considerations guide the choice between the first-party API and a cloud platform: the team's infrastructure, which features are available, its compliance requirements and its pricing preferences.